**Q: Live view of what a Claude Managed Agents session is doing? Python.**

Open the session's event stream with `client.beta.sessions.events.stream` in the Anthropic Python SDK and branch on `ev.type`. An `agent.tool_use` event carries the tool in `ev.name` and its arguments in `ev.input`, such as `file_path` or `command`. An `agent.message` event holds text blocks in `ev.content`. A `session.status_idle` event reports why the agent stopped in `ev.stop_reason.type`, and that is your cue to leave the loop. The call needs the Managed Agents beta value:

```python
BETAS = ["managed-agents-2026-04-01"]

with client.beta.sessions.events.stream(session.id, betas=BETAS) as stream:
    for ev in stream:
        if ev.type == "agent.tool_use":
            target = ev.input.get("file_path") or ev.input.get("command") or ""
            print(f"[{ev.name}] {str(target)[:100]}")
        elif ev.type == "agent.message":
            print("".join(b.text for b in ev.content if b.type == "text"), end="")
        elif ev.type == "session.status_idle":
            print(f"\n[idle] stop_reason={ev.stop_reason.type}")
            break
```